Two variable prefixes, `CLAUDE_` and `LC_`, are the wrong place for other secrets in a job that runs Anthropic's CI vulnerability scan. Three further places must hold no credential at all: the checked-out repository, the `claude_args` input that passes arguments to Claude Code, and the `model_base_url` input that points to a model gateway. This guidance on secrets appears among the limits of the Claude Security GitHub Action.